**Single use of fallback credit tokens from message threads**

One redemption is all that a fallback credit token from a message thread allows. The token accompanies the retry of a refused request on a fallback model, so the conversation's caching isn't paid for a second time (beta `fallback-credit-2026-07-01`). After it has been redeemed, any further retry has to go out with no token. Code that presents the spent token again gets status 400, type `invalid_request_error`, from the Claude API with this message:

```text
fallback_credit_token: has already been redeemed; retry without it
```